`limits.event_stream_idle_timeout` and `limits.max_streams_per_session` govern client event streams on a self-hosted Claude Managed Agents server. The timeout (`CMA_LIMITS__EVENT_STREAM_IDLE_TIMEOUT`, default `10m`) is how long a stream can go without an event before the server closes it, and it must be greater than zero. The stream cap (`CMA_LIMITS__MAX_STREAMS_PER_SESSION`, default `64`) is how many streams clients can have open on each server for one session and its threads. At the cap, an attempt to open another returns a `429` error. Only the cap accepts `0`, which means no limit.